**Telling revoke errors apart in the Claude API**

A client that needs to know which specific error a Revoke API Key request produced has to look in the response body, since `sandbox_egress_restricted` and `api_key_requester_unconfirmed` both arrive as HTTP 403. For this Claude API endpoint, which permanently turns off a key through `POST /v1/organizations/api_keys/{api_key_id}/revoke`, the code is the value of `error.details.error_code`.